Eval runs for a library's book-blurb generator have been going for days, and the developer has no rule for ending the hunt for a cheaper Claude API setup. Untested model and effort combinations remain on the list.

Leftover combinations don't have to be run. The model × effort cost walk stops when two conditions hold together. First, no unprobed cell, meaning a model tier at an effort level, projects below c*, the cost of the incumbent that cleared the quality floor. Second, the extension trigger is quiet. That trigger fires when the top row's low-effort cell failed and the row's passing cells price near the tier above the grid. The developer projects each remaining cell's cost, compares it with c*, and checks the trigger. If both tests come back clear, the incumbent is the answer.